A marketing copy generator has a shared request helper that always includes `temperature`, left at its default value. After the model changes from Claude Sonnet 4.6 to Claude Sonnet 5.6, requests come back with a 400 error, though nobody tuned anything.

The presence of the field is the cause. Claude Sonnet 5.6 returns a 400 error whenever the request body contains `temperature`, `top_p` or `top_k`, the sampling parameters, even at default values. Claude API versions before `2026-10-21` are narrower: they return the error only for a non-default value, or when `temperature` and `top_p` are sent together. A service on such a version could pass with the same helper.

The fix is to delete all three fields from the helper. The team then guides tone and variety through the prompt, for example by asking for playful headlines that differ from one another.